**`connect()` in the Zoom plugin's `ZoomWebSocketClient`**

The `connect()` method of `ZoomWebSocketClient`, the example class in the partner-built Zoom plugin's WebSocket connection reference (anthropics/knowledge-work-plugins), fetches an access token before anything else. It then opens Zoom's WebSocket URL with the subscription ID and token as query parameters. Once the `open` event fires, it zeroes the reconnect counter, starts the ping interval and schedules the token refresh.

```javascript
await this.getAccessToken();

const url = `wss://ws.zoom.us/ws?subscriptionId=${this.config.subscriptionId}&access_token=${this.accessToken}`;

this.ws = new WebSocket(url);

this.ws.on('open', () => {
  console.log('WebSocket connected');
  this.reconnectAttempts = 0;
  this.startPing();
  this.scheduleTokenRefresh();
});
```